**Why the eval runner leaves cost alone**

No cost calculation belongs in the runner for `/claude-api hillclimb`, the workflow that reruns an eval after each change to a Claude-powered app. Cost is derived afterward, row by row: the model's rates are applied to `usage`, and judge calls contribute through `judge_model` and `judge_usage` where present. For `cost_usd` to stay correct through a model swap, each `results.jsonl` row must name the model that the API response reported rather than the configured one. That value goes in `model`.